Minutes after pointing a workspace away from its Amazon S3 bucket, the operator of a warehouse inventory assistant wonders where the workspace's new safety data will go, and whether the bucket can already be thrown away.

The operator used the Claude Admin API to set `inference_data_privacy.safeguards_storage` to type `internal`. That change takes the workspace off Enterprise Frontier Safeguards (EFS), the beta feature under which Sealed Safety Data was sent to the customer-owned bucket.

The detach is not immediate, just as an attach is not, so the bucket and Anthropic's access to it must stay in place. After the change takes effect, the workspace's new Sealed Safety Data goes to Anthropic-managed storage. One exception applies: a workspace that returns to Legacy Zero Data Retention (ZDR) doesn't send its new Sealed Safety Data there.